**Q: C to Java in Anthropic's Code Modernization Playbook: what happens to the data types?**

A: In the playbook's illustrative claims processing code, the C version keeps amounts as `double` fields in a `ClaimRecord` struct and defines status codes as characters:

```c
#define APPROVED 'A'
#define DENIED 'D'
#define PENDING 'P'
```

The Java translation, facilitated by Claude Code, is a `ClaimProcessingService` class annotated `@Service` and `@Transactional`. Its nested `ClaimRecord` carries `@Data` and `@Builder`, monetary amounts become `BigDecimal`, and the status gets its own `ClaimStatus` type:

```java
@Service
@Transactional
public class ClaimProcessingService {

  @Data
  @Builder
  public static class ClaimRecord {
    private Long claimId;
    private String policyNumber;
    private BigDecimal claimAmount;
    private BigDecimal deductible;
    private BigDecimal coverageLimit;
    private ClaimStatus approvalStatus;
  }
```